**`group_by[]=organization_id`: separate rows per child**

`group_by[]=organization_id` gives every child organization its own rows in Claude's beta Usage and Cost Analytics API, and only a parent organization's key may send it. The filter `organization_ids[]`, also parent-only, narrows the report to the children listed; an ID that doesn't belong to one of the parent's children matches nothing. This Python SDK example prints each child's October cost, which `amount` expresses in cents.

```python
import anthropic

client = anthropic.Anthropic()

rows = client.beta.organization.analytics.cost.list(
    starting_at="2026-10-01T00:00:00Z",
    ending_at="2026-11-01T00:00:00Z",
    group_by=["organization_id"],
    limit=100,
)

for row in rows:
    print(f"{row.group.organization_id}: {row.cost.amount} cents")
```